**Listing project attachments only gave me 20 items. Can I ask for 500 at once?**

Not 500. On the Claude Compliance API's List project attachments endpoint (`GET /v1/compliance/apps/projects/{project_id}/attachments`), the optional `limit` query parameter sets the maximum number of results, and it accepts values from 1 to 100. You got 20 because that is the default when `limit` is omitted. The largest page you can request looks like this:

```
GET /v1/compliance/apps/projects/{project_id}/attachments?limit=100
```

If the project holds more attachments than fit on one page, `has_more` in the response tells you so, and you pass the `next_page` value as `page` in the following request.